**Chat results say little about the agent loop**

An overnight agent and a live chat feature may authenticate with one key and call the same model, say Claude Sonnet 5.5, yet they are different harnesses. Whether replayed `thinking` blocks still match their history has to be profiled for the chat path, then again for the agent loop, and fixes and validations follow the same split. Preserved-thinking migration calls each such path a traffic class and notes them while establishing scope.